**Numbered row names in agent view (Claude Code v2.1.246)**

Agent view, opened with `claude agents` and in research preview, lists Claude Code's background sessions as rows. Claude Code v2.1.246 changed what happened when a named conversation was backgrounded again: the new row could receive a numbered name such as `my-session (2)`, while the existing row kept its original name. Before that release, Claude Code added the second row under the identical name, so both rows carried the same label.